Priya builds a customer-facing assistant for a bike rental shop using the Claude API and Python. Her assistant chats well, but whenever a question depends on data that lives in her own code, it has nothing to work with. She wonders whether she needs some special framework or class hierarchy to connect the two.

She needs a tool function. In an AI application built with Claude, a tool function is a plain Python function, written with an ordinary `def`, that gets executed when Claude decides it needs extra information to help a user. Claude makes the decision based on the conversation, and the function supplies the additional data. Priya writes the function first, then writes a JSON schema that describes it to Claude, and then integrates it into her chat system.